An engineer starting work on a sales chatbot for Spanish-speaking customers asks a colleague what tends to go wrong before such a product can be trusted with real business.

Vambe, a Chilean conversational AI startup, faced three technical barriers before integrating Claude, according to its Claude Platform case study. First, previous AI models lost context mid-conversation, repeated information, or struggled with regional language, which matters when a customer in Mexico City uses different expressions than one in Buenos Aires. Second, lead qualification needed nuanced judgment that other models couldn't deliver: telling a customer ready to buy from one just browsing, then responding appropriately. Third, as the platform moved beyond chat to updating CRMs (customer records systems), processing payments and scheduling appointments, Vambe needed a model that could reliably follow complex instructions without errors.